**SDK primitives by stage in the guided demo**

Stages 0, 1 and 2 of the guided demo in Anthropic's agent-sdk-workshop repository each introduce a primitive, meaning a basic building block, of the Claude Agent SDK for Python:

- Stage 0, basic chat, uses `ClaudeSDKClient` plus `system_prompt`.
- Stage 1, tools, uses `@tool` plus `create_sdk_mcp_server`.
- Stage 2, sub-agents, uses `AgentDefinition` plus the `Task` tool.

Stage 0 runs with every switch in `config.py` set to `False`, Stage 1 sets `ENABLE_TOOLS = True`, and Stage 2 sets `ENABLE_SUBAGENTS = True`.